**Q: We spent months adding nagging instructions so an older Claude model wouldn't cut corners. Keep them as insurance when we upgrade to Claude 4.6?**

Scale them back. Instructions of that type are known as anti-laziness prompting: wording that urges the model toward greater thoroughness or more aggressive tool use. Earlier Claude models sometimes needed the push. Claude 4.6 models are more proactive on their own, so the same lines might overtrigger, meaning the model responds to them more strongly than you intended. That makes the old wording a possible source of trouble rather than free insurance. During migration, go through your prompts, find the passages demanding extra thoroughness or heavier tool use, and reduce them.